**Entry points the agent found in canary?**

Five. `canary` is the demo command-line C program in the Claude Cookbook recipe "The vulnerability detection agent" (April 22, 2026), and the sample refined threat model, written by an agent running `claude-opus-4-7` on the Python Claude Agent SDK, lists these:

1. The `argv[1]` path, opened with `fopen(..., "rb")`.
2. The first 4096 bytes of file contents, read with `fread` into `buf` and dispatched on `buf[0]`.
3. The `parse_alpha` payload (`A` prefix), copied into a 32-byte heap buffer.
4. The `parse_bravo` payload (`B` prefix), copied into a 16-byte stack buffer.
5. The `parse_charlie` payload (`C` prefix), copied into a 64-byte heap buffer, where the first byte may trigger an early `free`.